The file object is what the Claude Files API returns after an upload. It includes `id`, `type`, `filename`, `mime_type`, `size_bytes`, `created_at`, `downloadable`, and `expires_at`. The `type` is `"file"`, and `expires_at` can be `null`, as in this response:

```json
{
  "id": "file_011CNha8iCJcU1wXNR6q4V8w",
  "type": "file",
  "filename": "document.pdf",
  "mime_type": "application/pdf",
  "size_bytes": 1024000,
  "created_at": "2025-01-01T00:00:00Z",
  "downloadable": false,
  "expires_at": null
}
```